**I've used AI for a while, and my best sessions feel less like delegating and more like working something out with a colleague. Where does that fit in Claude Academy's AI Fluency framework?**

What you describe is Augmentation. In the Claude Academy course "AI Fluency: Framework & Foundations", Augmentation means that you and the AI collaborate as partners, and the partnership covers both creative thinking and task execution. So it includes developing ideas together as well as getting the work done together. Delegating a specific task through instructions is a different mode, which the course calls Automation. The third mode, Agency, has the AI working independently on your behalf after you configure it.